**Concurrent changes to Claude Tag settings**

Two changes can overlap, for example when a script is running Update Slack Channel and another change lands before the request finishes. The script's request may then fail, and in most such cases none of its settings were saved, though this outcome is usual and not guaranteed. The Claude Tag API (beta, Claude Enterprise organizations only) reports this situation as a `409` conflict error.